The Equity Research Initiation Report Template is a file, `assets/report-template.md`, inside the initiating-coverage skill. That skill belongs to the equity-research vertical plugin in Anthropic's GitHub repository anthropics/financial-services. The template lays out the structure of an initiation report, and one rule that it marks as critical concerns figures: every chart, graph and table must follow the strict figure numbering conventions that professional equity research uses.